**Self-hosted Claude Managed Agents: two routes in**

Self-hosted Claude Managed Agents is reached in one of two ways, depending on whether your organization has access yet. To request access, get in touch with your Anthropic account team. If you're a member of a Claude Console organization that has access already, sign in to the Claude Console at https://platform.claude.com and switch to that organization.